**Eighteen models across five families on Anthropic-managed Google Cloud**

Five model families can take part when a faster executor model consults a stronger advisor model on Claude Models on Google Cloud (Anthropic managed). Haiku contributes Claude Haiku 4.5 and 5.5. Sonnet is covered at Claude Sonnet 4.6, 5, 5.5 and 5.6, while Opus is covered at Claude Opus 4.6, 4.7, 4.8, 5, 5.5 and 5.6. Claude Fable and Claude Mythos each appear in versions 5, 5.1 and 5.2. Together these are the supported models for the advisor tool on that platform, where it runs in beta through the Messages API.